# Copied Text and New Text in the Initiating-Coverage Report

The final report of the initiating-coverage skill, in the equity-research plugin of Anthropic's financial-services repository on GitHub, draws its prose from two kinds of work. Task 5 (Report Assembly) gives Claude a different instruction for each.

| Part of the report | What Claude is told to do | Length |
|---|---|---|
| "Company 101" content | Copy all of it verbatim from Task 1 | 6-8K words |
| Projection assumptions | Write them in detail | 2,000-3,000 words |
| Scenario analysis | Write it comprehensively | 1,500-2,000 words |

**The copied part.** "Company 101" is the workflow's name for the company research produced in Task 1. It already exists when assembly begins, so the closing instruction is to carry the whole of it into the report word for word. The workflow's list of pitfalls names rewriting this material as a mistake and directs writing effort toward projections, scenarios and valuation.

**The written part.** Projection assumptions are expected to go product by product and region by region. The scenario analysis needs specific parameters for the Bull, Base and Bear cases. Taken together, the two pieces call for 3,500 to 5,000 words of new prose.

**What the two share.** Copying and writing both consume tokens, the units of text that a model reads and generates. The workflow does not treat that cost as grounds for trimming either part. Claude is told to spend whatever tokens a complete, professional report requires. Running low is described as "expected and acceptable" for Task 5, and the instruction in that situation is to keep going.